A browser action in Anthropic's beta Messages API can be aimed either at a point or at an element. A point is measured in viewport pixels, as in a full-viewport screenshot: `x` counts from the left edge, `y` counts from the top edge, and neither can fall below 0. That form is `BetaBrowserCoordinateTarget`, marked `type: "coordinate"`, and the element form is `BetaBrowserRefTarget`. The union that admits both is named `BetaBrowserClickTarget`.

```json
{"target": {"type": "coordinate", "x": 0, "y": 75}}
```